**What difference does the trailing `Z` make in Zoom API timestamps?**

It decides whether Zoom reads the value as UTC or as local time. The `build-zoom-rest-api-app` skill in the partner-built Zoom plugin for Claude describes two formats for the Zoom REST API:

- `yyyy-MM-ddTHH:mm:ssZ`, with the `Z` suffix, is UTC time.
- `yyyy-MM-ddTHH:mm:ss`, without the `Z`, is local time and uses the `timezone` field.

The skill's create-meeting example sends `"start_time": "2025-03-15T10:00:00Z"`, which means 10:00 UTC because of the suffix. Not every endpoint takes both forms: some report APIs only accept UTC, so the skill says to check the API reference for each endpoint.